Running hosting-ready MCP Python SDK code on your own computer takes two changes. The list of accepted hostnames needs `"localhost:*"`, and the server should stay closed to other people on your network:

```python
from mcp.server.transport_security import TransportSecuritySettings

security = TransportSecuritySettings(
    allowed_hosts=["rooms.example.com", "rooms.example.com:*", "localhost:*"],
)

if __name__ == "__main__":
    mcp.run(transport="streamable-http", transport_security=security)
```

This call omits the argument that a hosted server needs for network requests, `host="0.0.0.0"`. In its absence, the MCP server is reachable only by programs on the same machine.